**Do server tools like web search work in batches?**

I thought anything with a multi-step tool loop had to be a synchronous call. Can I submit Claude API requests with web search as a batch, and what if one runs long?

**Answer:** You can: all server tools, meaning the tools that Anthropic runs for you, support batch processing. The server-side agentic loop that executes the tool calls runs as it does for synchronous requests, with a higher per-turn iteration limit.

A request can still reach that limit. When it does, the response ends with `stop_reason: "pause_turn"`. To continue the turn, submit a follow-up request containing the returned content, so check the stop reason of each batch result.